**`Plugin "<name>" is blocked by your organization's policy and cannot be installed`**

Claude Code refuses an install with this line, and an enable with the same line ending `cannot be enabled`. It means managed settings block the plugin, its marketplace (the catalog it comes from), or a dependency it needs. Ask your administrator which entry applies. An install or update can instead name the reason:

```text
Plugin "<name>" is from marketplace "<marketplace>", which is blocked by your organization's policy
Plugin "<name>" depends on "<dep>", which is blocked by your organization's policy
```